A retired teacher named Hollis used to make flyers for his community garden in a separate design tool from Anthropic. He returns after a long break, finds that the separate tool no longer exists, and assumes he must pay for a subscription or switch something on to get it back.

Neither step is needed. The standalone version of Claude Design closed on December 14, 2026, and Claude Design lives inside Claude as a way to create visual work by chatting. It is available on the Free, Pro, Max, Ultra, Team and Enterprise plans, and it is on by default. Hollis can ask Claude for a flyer in any chat. One limit applies to his Free plan: it doesn't include design systems in Claude, though he can download any that he owns from the standalone version.